Camille Hoang's team just shipped event subscriptions in their agent framework, following the Model Context Protocol's Events extension. A prospective user writes to say that the public compatibility table doesn't show it, and Camille wonders whether she needs to apply somewhere or wait to be noticed.

The table is the MCP Extension Support Matrix, which shows which MCP clients implement which official extensions. The community maintains it, and the final step in adding extension support to a client is to submit a pull request that updates the matrix. Pull requests go to github.com/modelcontextprotocol/modelcontextprotocol. If her framework handles only some Events delivery modes, the entry names them, since a check means poll, push and webhook are all supported. The same pull request route serves for correcting inaccuracies.